The Claude for Manufacturing live-dashboard rules cover the case where two artifacts share a dashboard's exact title, such as two pages both titled `Fairview: Quality Register`. The skill uses whichever one is named by the URL stored in the `## Dashboards` line on the Open work page. When no URL is stored, it picks the most recently updated artifact and lists both URLs in the run output. The reason given is that an unattended run cannot ask which one is right, so it says which it used.